**A passenger can ask our Claude-based airline assistant "when does my connection leave?" in any phrasing. My manager says we might still be non-promptable. On what grounds?**

On the grounds of limited output. Claude Platform decides between promptable and non-promptable by what end customers can do, and its typical airline support assistant is non-promptable even though passengers ask questions in their own words. Three behaviors earn that classification:

1. Answers are drawn only from the airline's flight data, its policies, and the passenger's bookings.
2. Each answer is checked against those sources before it is displayed.
3. Other requests are declined.

Compare your assistant with all three. If it behaves differently from this typical version, classify it by what your passengers can actually do.